Porting an application to Claude in Amazon Bedrock touches four items: how it authenticates, which features are available, which regions it can use, and how it names the model. All four are described at `https://platform.claude.com/docs/en/build-with-claude/claude-in-amazon-bedrock.md`. For the model name the rule is short: on this route every model ID begins with the prefix `anthropic.`. The SDK client that accepts those IDs is `AnthropicBedrockMantle`.